A supervising attorney is halfway through clinic setup when a student calls from the courthouse. She has to leave now and doesn't want to lose her answers.

In Anthropic's legal-clinic plugin (claude-for-legal GitHub repository), she can say "pause", "stop" or "let me come back to this". The `cold-start-interview` skill then has Claude write a partial configuration to `~/.claude/plugins/config/claude-for-legal/legal-clinic/CLAUDE.md` with this comment at the top:

```
<!-- SETUP PAUSED AT: [section name] — run /legal-clinic:cold-start-interview to resume -->
```

Unanswered fields get `[PENDING]` markers, which are distinct from `[PLACEHOLDER]` markers.

When she runs `/legal-clinic:cold-start-interview` again, Claude finds the paused file, says where she stopped and that her earlier answers are saved, and asks, "Pick up where we left off, or start over?" The skill tells Claude not to re-ask questions she has already answered.